Two colleagues at a translation agency both have messy Google Drives. Tomas knows exactly what he wants: one folder per client. Lena has no plan at all, except that her "Thesis" folder must stay as it is and that she likes folder names that begin with the year.

Claude in Chrome, the browser extension for paid Claude subscribers, handles both cases. Tomas can describe the organization he wants in his prompt. Lena can let Claude work out a structure from whatever it finds in her Drive. Either way, any folders to preserve and any preferred naming convention belong in the prompt itself. Lena would therefore log into Google Drive and write something like: "Organize my Drive into a structure that fits what's there. Leave my Thesis folder untouched, and start new folder names with the year."